Matching columns by identical names seemed safe to an analyst at a parking-payments app, yet organizations never line up, and one control's events seem to belong to nothing.

The Compliance API's Security posture response and its Activity Feed records name things differently. The response's `organization_id` has the same value as the activity's `organization_uuid`. The activity also has its own `organization_id`, but that one carries the `org_` prefix and is the wrong join key.

Controls join from `controls[].id` in the response to `control` in the activity. There is one exception: an activity that names `mdm_cowork_required_organization` counts as one for `mdm_chat_required_organization`. In Python, the join key for a stored activity looks like this:

```python
def join_key(activity):
    control = activity["control"]
    if control == "mdm_cowork_required_organization":
        control = "mdm_chat_required_organization"
    return activity["organization_uuid"], control
```